**`AssistantMessage` fields in the hosted agent's stream**

`AssistantMessage` is the Claude Agent SDK message that carries the agent's output. As streamed by the server in the Claude Cookbook notebook "Hosting your agent" (May 22, 2026, Python SDK), it contains `content`, `model`, `parent_tool_use_id`, `error` and `usage`. The `content` value is a list of blocks, and the reply text sits in a block's `text` field. A shortened example from the notebook's run:

```
{"content": [{"text": "Sure! Here's a summary ..."}], "model": "claude-sonnet-4-6", "parent_tool_use_id": null, "error": null, "usage": {...}, "type": "AssistantMessage"}
```